**Two intuitions that benchmarking contradicts**

It seems natural that the highest setting would click most accurately and that no thinking at all would be cheapest in output tokens. For Claude Sonnet 4.6 and Claude Opus 4.6 on the `computer_20251124` tool, which needs a beta header, internal benchmarking supports neither idea. The top level costs extra tokens with no gain on UI tasks, and disabling thinking consumes more output tokens than the `low` level, where fewer errors lead to fewer retries. In terms of the `effort` setting, skip `max` and consider `low` for cost-sensitive loops.